**An Owner's questions after archiving a compromised MCP tunnel in Claude Enterprise**

These answers are for an Owner or Primary Owner whose MCP tunnel has been archived and whose engineer has stopped the tunnel stack. The tunnel routed requests to the organization's MCP servers.

*What happens to the tunnel's connectors?*
You remove them. Open **Organization settings > Connectors** (https://claude.ai/admin-settings/connectors) and remove every custom connector that points at the tunnel domain. Skip this if they are already gone.

*Who has to hear about the incident?*
Your Anthropic account team. If revoking a setup token or connect token failed, include that in the report.

*Do the servers behind the tunnel need attention?*
They do. Each server that the tunnel routes to, authorization servers among them, needs the OAuth tokens and secrets that it issued rotated. The saved tunnel logs and the MCP servers' own logs are then reviewed for unrecognized activity.

*Why is the engineer deleting credentials from a stack that is already stopped?*
A new install must not use the old certificate authority (CA) again. The engineer deletes the stored credentials, including your own CA if you deployed one, and works in that install's own cluster context, name and directory. Backups are deleted once no install uses the CA. If your security team needs evidence, one copy goes into encrypted offline storage before anything is deleted, and that copy is kept.

*How does service come back?*
Archiving is permanent, so you and the engineer build a new tunnel together. A cluster or host that could be compromised is rebuilt or replaced first. You then follow the Helm or Docker Compose setup with new tokens and a new CA, and add the connectors again with their new URLs.